**Two `predefined_agents` lists, one set of rules**

The `predefined_agents` field appears twice in a Claude Managed Agents (beta) `multiagent` block, once under `subagents` and once under `workflows`. These are separate lists, and each is empty by default. Adding an agent to one leaves the other unchanged. What they have in common is their format: both accept the same entry forms (an ID reference, a versioned reference, a bare ID string, or `{"type": "self"}`) and follow the same rules. They belong to the `multiagent_20261001` type, which Amazon Bedrock doesn't support.